**I maintain one admin tool that has to update workspaces on the Claude API, Claude Platform on AWS and Google Cloud. How much needs to be written three times?**

Judging by the three Update Workspace examples, the payload can be shared. The Claude API, Claude Platform on AWS and Google Cloud (Anthropic managed) versions all send `Content-Type: application/json`, `anthropic-version: 2026-10-21` and this body:

```json
{
  "display_color": "#6C5BB9",
  "external_key_id": "ekey_01SDCCSbTxrXDpWc1phhtcfK",
  "name": "Workspace Name",
  "tags": {"env": "prod", "team": "platform"},
  "user_profile_id": "uprof_01SDCCSbTxrXDpWc1phhtcfK"
}
```

The examples differ in URL, in authentication (API key bearer, AWS SigV4 signing, Google access token bearer) and in the `anthropic-workspace-id` header that only AWS sends. One value needs care: on AWS, `external_key_id` for an AWS KMS key is the key's ARN. Once set, neither `external_key_id` nor `user_profile_id` can be replaced or removed.